**Why am I getting `scan-unavailable` with a hyphen?**

*My code compares the `reason` of an errored plugin scan against `scan_unavailable` and never matches. The Claude Plugins API is sending me hyphens. Typo on their end?*

Check whether your requests send the `ce-plugins-2026-09-01` beta. A Plugins API request that sends it gets the `reason` values for a content scan with `status` `errored` spelled with hyphens in place of underscores:

| Underscore form | With `ce-plugins-2026-09-01` |
| --- | --- |
| `scan_invalid_archive` | `scan-invalid-archive` |
| `scan_did_not_finish` | `scan-did-not-finish` |
| `scan_unavailable` | `scan-unavailable` |

If your requests send that beta, compare against the hyphenated spellings.